Before a product launch held on Zoom Events, a marketing manager named Siobhan asks whether the event's messages have actually gone out, and which kinds of message the event has. Her team wants to check this from their own reporting tool.

Two read endpoints answer her questions. The granular OAuth scopes reference in the Zoom plugin for Claude, kept in the anthropics/knowledge-work-plugins repository, pairs each Zoom API endpoint with a granular scope, which is the permission string for that call. In the Zoom Events Emails group, listing the sent status of event emails uses `zoom_events:read:list_emails_status`, and listing event email types uses `zoom_events:read:list_email_types`.

Both scopes also come in an `:admin` variant: `zoom_events:read:list_emails_status:admin` and `zoom_events:read:list_email_types:admin`. These two endpoints are the only ones in the Emails table, and both are read operations.